**Read, write, not offered: the three tiers of the Orla connector for Claude**

The Orla connector in the Claude marketplace gives Claude access to a user's books in Orla, a bookkeeping service, for reading and light bookkeeping only. Its capabilities fall into three tiers.

| Tier | What it covers, according to Orla's listing |
|---|---|
| Read | Accounts and balances across every rail; transactions with dates and payees; categories; budgets and the spending against them; the current worth of the space; shared expenses and who owes whom; the queue of payments waiting for a human signature |
| Write | Recording a transaction; correcting a transaction's category, payee or note; setting a budget's limit; recording a shared expense |
| Not offered | Payments, transfers, card details, fraud verdicts |

The read tier follows the user's own access, since the connector reads what the user can read. Its reach is set at connection time: on the consent screen the user ticks which spaces the connection may see. That screen also displays the two hosts that were actually verified, namely the origin of the request and the destination of the browser.

The write tier is a closed list of four actions. They record and sort; none of them moves money.

The third tier is a matter of absence rather than refusal. Payments, transfers, card details and fraud verdicts are not offered at the connector's address at all, so, as Orla puts it, "there is nothing for it to be refused." Orla does have those tools, but keeps them behind a separate door with a human signature in front of them. The connector can therefore see a payment waiting in the signature queue without being able to make it.